One helper function builds every request in a dental-supply ordering bot, and it tucks the clinic's identifier into the JSON payload. The bot runs on Claude Models on Google Cloud (Google managed), and each clinic has a user profile, whose ID attributes requests to that end customer.

The payload is the wrong place on this platform. The ID belongs in a header, not in the request body:

```
anthropic-user-profile-id: uprof_011CZkZCu8hGbp5mYRQgUmz9
```

With an SDK, the developer uses the latest version of the platform's client (`AnthropicVertex` in Python) and passes the ID in its user profile argument, and the client sends the header. A malformed ID is rejected with a `400`, but a successful response doesn't confirm that the ID matches one of the bot's profiles. The helper should send only IDs that the company created, from projects that it linked.